Planning an edit to a workbook requires knowing which cell holds what, and a preview without cell coordinates cannot supply that. Such a preview still works for a fast read: each sheet appears under its own `## SheetName` heading, and `.xlsm` workbooks are handled too. The command in question is `markitdown file.xlsx`, which the xlsx skill in Anthropic's anthropics/skills repository recommends for a quick look only, not as a basis for edits.